After you change plans, Claude Code may still hold cached entitlements from before the change, and its availability check for Remote Control can then come back off for your account. Run `claude auth logout` followed by `claude auth login` so the entitlements are refreshed, and update Claude Code if your version is old. Out-of-date entitlements are the usual reason for the error "Remote Control isn't enabled for this account". Remote Control itself is offered on Pro, Max, Ultra, Team, and Enterprise plans, and on Team and Enterprise an Owner must first turn it on.